**Can Claude tell me where something is in an image, or only what it is?**

*I'm new to the Claude API. I want to pull fields out of scanned forms, and I need to know where each field sits on the page. Is that a job for Claude at all?*

Yes. Claude can locate regions of an image and label them, giving back bounding boxes (rectangles around an element) or points. Tables, form fields, chart elements and UI components are all typical targets, so your forms fit. The same ability supports OCR pipelines, chart parsing, finding UI elements, and any job where your code acts on one particular part of a picture. Keep in mind that the pixel positions refer to the image after Claude resizes it, so pre-resize your scans or rescale the results.